**The `task-budgets-2026-03-13` beta header**

`task-budgets-2026-03-13` is the beta header required for task budgets, which give Claude an advisory token allowance for a full agentic loop. The feature is used through the Messages API with a supported model, such as Claude Opus 5.6. In the Python SDK the header is passed in `betas`:

```python
client = anthropic.Anthropic()

with client.beta.messages.stream(
    model="claude-opus-5-6",
    max_tokens=128000,
    output_config={"task_budget": {"type": "tokens", "total": 64000}},
    messages=[{"role": "user", "content": "Review the codebase and propose a refactor plan."}],
    betas=["task-budgets-2026-03-13"],
) as stream:
    response = stream.get_final_message()
```